Turning a student's own class notes into flashcards, quizzes and summaries is the job of an AI study layer built on Claude. That layer is Notability Learn, and it sits inside Notability, a digital note-taking app from a software startup in North America. The app's users number in the millions and include both students and professionals, who record their ideas by writing by hand, by typing or by capturing audio.